**`routes` in my MCP tunnel proxy config had to be a map, not a list. Is the upstream IP allowlist a map too?**

No, it is a YAML list of CIDRs under `upstream.allowed_ips` in `config/mcp-proxy.yaml`. Here is an example for MCP tunnels on Claude Platform (research preview):

```yaml
upstream:
  allowed_ips:
    - 10.0.0.0/8
    - 172.16.0.0/12
    - 192.168.0.0/16
    - 127.0.0.0/8       # loopback, for local testing only
```

The first three lines restate the RFC1918 private ranges. They are written out because setting `allowed_ips` replaces the proxy's default allowlist. The last line adds loopback, which is meant for local testing only, so leave it out of other deployments.